**Q: I came across something called customer-escalation in Anthropic's support plugin. What does it actually do?**

It turns a support issue into a structured escalation brief, a written handoff addressed to engineering, product, or leadership. The customer-escalation skill belongs to the customer-support plugin in Anthropic's GitHub repository anthropics/knowledge-work-plugins, and it is a set of instructions for Claude. Its work has four parts: gathering context about the issue, structuring reproduction steps, assessing the business impact, and identifying the right escalation target. The plugin is designed primarily for Cowork, Anthropic's agentic desktop application, though it also works in Claude Code.